**Worked Example: Tightening an Issue Search Tool**

Suppose an MCP server has a tool named `search_issues`, described as "Searches for issues." The tool-design reference of the `build-mcp-server` skill, in the `mcp-server-dev` plugin of anthropics/claude-plugins-official on GitHub, says that Claude will call a tool worded this way for anything vaguely search-shaped, including jobs it can't do. Its advice leads to three revisions.

**Step 1: rewrite the description.** The reference treats it as "the contract" and the only text Claude reads before choosing to call the tool. Its improved version states the action, the return value and the exclusions:

```
search_issues — Search issues by keyword across title and body. Returns up
to `limit` results ranked by recency. Does NOT search comments or PRs —
use search_comments / search_prs for those.
```

**Step 2: constrain and describe the parameters.** Each constraint placed in the schema is one fewer thing that can go wrong at runtime. A choice becomes an enum, and a limit becomes a bounded integer with a default. Every parameter also gets `.describe()` text, which shows up in the schema Claude sees:

```typescript
{
  query: z.string().describe("Keywords to search for. Supports quoted phrases."),
  status: z.enum(["open", "closed", "all"]).default("open")
    .describe("Filter by status. Use 'all' to include closed items."),
  limit: z.number().int().min(1).max(50).default(10)
    .describe("Max results. Hard cap at 50."),
}
```

Had the tool taken an ID, the reference would favor a pattern such as `z.string().regex(/^usr_[a-z0-9]{12}$/)` over plain `z.string()`.

**Step 3: shape the result.** Claude reads whatever sits in `content[].text`. Structured results should be JSON, produced with `JSON.stringify(result, null, 2)`, and should include the IDs needed for follow-up calls. When a payload is huge, the tool truncates it and says so: "Showing 10 of 847 results. Refine the query to narrow down."